Which systems fed an advisor's meeting prep doc, as of what dates, and what total underlies its figures, excluded positions named, are all answered in one place. The reference against which figures are framed is stated there once for reuse throughout. Three items are conditional: the saved portfolio used for analytics (when analytics ran), the Sources lines from the research read (when it ran), and a fee-basis line (when an included read carries the analytics platform's own advisory-fee assumption). The pre-meeting skill in Anthropic's Claude for Financial Advisors plugin calls this the Data Note.